**I assume `RUNBOOK.md` in the Zoom plugin's Android Meeting SDK skill is the file the skill starts from, and that it's mandatory. Correct?**

No on both counts. The Meeting SDK Android 5-Minute Preflight Runbook, part of the partner-built Zoom plugin for Claude in anthropics/knowledge-work-plugins, says that the skill's entrypoint is `SKILL.md`. It describes itself as an operational convention that is recommended, and it states plainly that it is not a required skill file. The runbook's role is to be a set of checks to run before deep debugging of an Android Meeting SDK integration.